# Walkthrough: where a rejected ZDR customer's traffic goes next

Suppose a scheduled check on Claude Platform returns `rejected` in `programs.efs.status` for an end customer whom the platform marked for zero data retention (ZDR). ZDR shares its mark with Enterprise Frontier Safeguards (EFS), which is why that field holds the result. Three actions follow.

**Stop ZDR.** Take the customer's requests for models under the platform's ZDR terms and move them to 30-day retention. The same move is due whenever Anthropic instructs it, even with no change in status, because the status doesn't show every refusal.

**Remove the mark** from the customer's user profile.

**Treat them as a customer without EFS.** This category holds customers who aren't eligible, along with those who receive neither EFS nor ZDR from the platform. Each has an unmarked user profile, created if none exists. Their requests carry the profile's ID and use the workspace without EFS.

The third action has two hazards.

- *Refusals from Access Transparency.* Check whether Access Transparency is on for the workspace without EFS or across the organization. If so, Anthropic can refuse the requests, because the user profile isn't approved. Ask the Anthropic account team how to serve such customers before sending the traffic.
- *The wrong fallback.* The workspace with EFS on is never an alternative for this customer. EFS applies to each request sent through it, and the resulting safety data is held in the platform's bucket.

A customer who is already on EFS is handled differently: their traffic comes off EFS through the dedicated procedure for that move.